The operations manager of an architecture studio wants her project teams to use a Zoom app, yet several colleagues say they are stopped whenever they try to add it. She is unsure whether to blame the app or something on the studio's side.

One place to look is named in "Enterprise App Deployment (Account-Wide Install / Approval)", a use-case guide in the Zoom plugin for Claude within Anthropic's `knowledge-work-plugins` GitHub repository. Among its common fix patterns is this line: "If users are blocked, check account admin Marketplace policies." These are the Zoom Marketplace policies held by the administrator of the Zoom account.

The manager's next step is therefore to ask whoever administers the studio's Zoom account to review those Marketplace policies. The guide presents this as a check for the specific case of blocked users, alongside its other fixes concerning audience, install flow, and scopes.